At a freight-tracking startup, a developer has written his own HTTP helper for managing team members and workspaces in the company's Anthropic organization. He maintains it next to the Python SDK that the product already uses, and he wonders whether the helper is needed at all.

For those tasks the SDK already has what he needs. The Admin API, which manages the organization itself, is available in every Anthropic SDK under `client.beta.organization`. The condition is the release date: SDK releases from August 26, 2026 on include it, so an older pinned version needs upgrading first.

For one-off jobs in a terminal, the `ant` CLI offers the Admin API under `ant beta:organization`. Both entry points carry "beta" in their names. The default SDK client and the CLI read the credential automatically, from `ANTHROPIC_API_KEY` or `ANTHROPIC_AUTH_TOKEN`, so his header-building code for these calls can go as well.